**How much faster did incident triage get at Deepgram with Claude?**

It went from a multi-day back-and-forth to verified root causes in minutes, according to Anthropic's case study on Deepgram, which builds speech-to-text and text-to-speech models.

The old process explains the gap. When a customer reported something like a spike in text-to-speech errors, a Deepgram engineer pulled logs and metrics by hand, pieced them together and wrote a response. The data lived in five places, and the engineer who fielded the report wasn't always the owner of the affected service. With Claude, triage is handled by agents that verify their own diagnoses.